`workflows.max_live_threads` and `limits.max_live_subagent_threads` count different things on a self-hosted Claude Managed Agents server. The first, `128` by default, counts the agents that all of one session's dynamic workflow runs have at once. The second, `25` by default, counts the subagent threads that the session holds, and workflow agents aren't included in it. With `store.backend: postgres`, workflow agents also have a separate limit equal in size to `scheduler.max_concurrent_turns`, the most turns that one server runs at once.